An open-source maintainer is building a bot that triages bug reports on GitHub. He started hand-writing a wrapper for every GitHub operation and would prefer to point the agent at a ready-made tool server.

Claude Managed Agents, a beta API, connects agents to MCP servers, which supply tools at a URL. In the Ruby SDK this takes two entries on `client.beta.agents.create`: a declaration in `mcp_servers` and an `mcp_toolset` in `tools`.

```ruby
agent = client.beta.agents.create(
  name: "GitHub Assistant",
  model: :"claude-opus-5-6",
  mcp_servers: [
    {type: "url", name: "github", url: "https://api.githubcopilot.com/mcp/"}
  ],
  tools: [
    {type: "mcp_toolset", mcp_server_name: "github"}
  ]
)
```

The declaration gives the server a `name` and a `url`. The toolset refers back to it through `mcp_server_name`, which matches that `name`, here `"github"`. Authentication stays out of this call: credentials go in a vault that the session attaches.